**The `url_not_in_prior_context` error result**

`url_not_in_prior_context` is an error result that the `web_fetch` tool returns to the agent in Claude Managed Agents. It occurs when the requested URL appears only in places that do not count as prior appearance in the session:

- Claude's own output
- The agent's system prompt
- An attached document
- The output of a tool such as `bash`, `read`, or an MCP tool

Sending the URL in the text of a `user.message` event makes it count.